**Will our company's default design system still be the default once it moves from claude.ai/design to Claude, or do I have to set it again?**

It can carry over on its own. If your organization's default design system moves from standalone Claude Design and is shared with everyone, it also becomes the default in Claude. The exception is when a default has already been set in Claude; in that case the moved one doesn't take over. Sharing is the condition to watch: keep the default design system published, and note that work moved while Organization-wide sharing is off arrives shared only with its owner and the people added by name.